**Browser memory keeps climbing the longer my Zoom Meeting SDK Web page is in use. What usually causes that, and is there an automatic cleanup setting?**

The Meeting SDK Web troubleshooting guide in the partner-built Zoom plugin (anthropics/knowledge-work-plugins) lists three causes of browser memory growing over time: multiple SDK instances, not cleaning up on unmount, and event listeners that are never removed. For automatic cleanup, it sets `leaveOnPageUnload` to `true` in `ZoomMtg.init()`:

```javascript
ZoomMtg.init({
  leaveOnPageUnload: true,  // Auto cleanup
});
```

In React apps, the same guide notes that calling `createClient()` in a component body creates a new client on every render, which is one way multiple instances arise.